**Comparing like with like in a baseline load test**

Latency measured at one concurrency can't be fairly set beside latency measured at another, so the MCP Inspector only compares a load run with its saved baseline when both were configured alike. They need matching tool or scenario steps, concurrency, duration, request count and rate, plus the same open loop, connections, churn and stage settings. Stepped runs are matched one stage at a time. If anything differs from the `--load-baseline` run, all the differences are printed and the run exits `1` with `load_baseline_mismatch`.